`ClientSession` from the Python `mcp` package accepts a read timeout, which is worth setting in a Claude Managed Agents (beta) self-hosted sandbox worker that serves wrapped Model Context Protocol (MCP) tools. Once the timeout is in place, a tool call that hangs ends as an error result and does not sit stalled. This example allows 60 seconds, using the `read` and `write` values returned by `streamable_http_client`:

```python
from datetime import timedelta
from mcp import ClientSession

ClientSession(read, write, read_timeout_seconds=timedelta(seconds=60))
```